`control` is a skill included in the Chameleon Control plugin for Claude. It covers how to answer questions about Chameleon projects, buildings, apartments, controllers, heating zones and meters using the Chameleon Control connector, the plugin's link to ai.chameleon-smarthome.com. The skill also covers how to connect that connector.